A trial monitor has read too many visit notes that say only "takes something for sleep", with no dose or dates. She wants a protocol that spells out what site staff must write down about participants' other medicines. Anthropic's clinical-trial-protocol skill in anthropics/healthcare sets this out in protocol Section 6.6, Concomitant Therapy.

All concomitant medications, those taken alongside the study intervention, are documented at each visit with seven details: drug name, dose, route, frequency, indication, start date and stop date. Medication changes are documented in real time, and the medications are recorded in the eCRF, the electronic case report form.

The record then gets used. At each visit the investigator reviews the medications, assessing for drug-drug interactions and for prohibited medications. Compliance with the concomitant therapy restrictions is documented as well. Under these rules the sleep aid would need a name, dose and start date.